**Finding who received an admin role on a parent organization**

When someone becomes an admin of a parent organization, or their existing admin role there is switched to another, the Claude API's compliance activity feed records the event. Two fields answer who was affected and what they ended up with: `user_id` names the person, and `role` holds their current role on the parent organization. In the results of `GET /v1/compliance/activities`, both grants and role changes appear under one type, `parent_organization_member_updated`.